**How do I limit an Anthropic Workload Identity Federation rule to one specific Kubernetes workload?**

Write out both the namespace and the service account name in `subject_prefix`, in the form `system:serviceaccount:<namespace>:<name>`, and leave off the trailing `*`. The federation rule compares this value with the `sub` claim of the pod's projected token, and an asterisk at the end would turn it into a prefix match. For a service account called `inference-worker` in the `inference` namespace that needs the Claude API, the `match` block is:

```json
"match": {
  "subject_prefix": "system:serviceaccount:inference:inference-worker",
  "audience": "https://api.anthropic.com"
}
```

Widening it to `system:serviceaccount:inference:*` suits only the case where all service accounts in that namespace should map to one Anthropic service account.